**Q:** Quick UX copy check! In our ticketing app, the "Assign to" selector lists teammates plus a few automated helpers. One helper runs on Claude Managed Agents, and I'd love to call out Claude. What text goes in that row?

**A:** Use "Claude Agent". Anthropic's branding guidelines for partners integrating Claude Managed Agents (beta) allow that name and prefer it for dropdown menus, which is what your selector is. The bare word "Claude" is allowed within a menu already labeled "Agents", and your "Assign to" list doesn't carry that label. If the helper already has a name of its own, "{YourAgentName} Powered by Claude" is another allowed form. Avoid "Claude Code Agent" and "Claude Cowork Agent", since both are disallowed. Leaving Claude out of the label is also an option, because Claude branding is optional.